Whether the bounding boxes in the pdf skill's `fields.json` are PDF coordinates or image pixels is shown by how each page's size is declared. Pixel positions refined by zooming into page images, the method called Approach B (Visual Estimation), go with `image_width` and `image_height`. Positions copied straight from the extracted `form_structure.json`, the method called Approach A (Structure-Based Coordinates), go with `pdf_width` and `pdf_height`. FORMS.md in Anthropic's anthropics/skills repository sets out this convention for filling PDF forms that have no fillable fields.